To make Claude Haiku 5.5 think less, there are two options: reduce the effort level, or turn thinking off while effort stays at `high` or lower. Thinking runs unless told otherwise and consumes part of `max_tokens`, so leave room for it. A request that combines `xhigh` or `max` effort with the off switch fails with a 400 error; omit `thinking` or send `thinking: {"type": "adaptive"}` in that case. The off switch in the Claude API is:

```
thinking: {"type": "disabled"}
```